Each question in a long attempt on a hard mathematics problem goes to a fresh worker, and each judging step goes to a fresh judge. No earlier subagent is resumed, reused or messaged. The orchestrating Claude Code session achieves this by making a new Agent tool call for every step and always naming the sub-agent in `subagent_type`. This fresh-launch rule belongs to the siege skill of the math-proof plugin, which is invoked as `/math-proof:siege`.